Someone at a parking app company picked a model for Claude in the dispatch channel on Slack, so the team assumes Claude is on there. It isn't. The developer has been treating a channel as either fully self-configured or fully inherited.

In the Claude Tag API (beta, Claude Enterprise organizations only), each setting has its own origin. Here is an excerpt of a channel read with `include_inherited` set to `true`:

```json
{
  "settings": {
    "enabled": false,
    "instructions": "Be brief.",
    "model": "claude-opus-5-6"
  },
  "sources": {
    "enabled": {
      "type": "slack_workspace",
      "slack_workspace_id": "slws_011CZkZnWa7xPc3uJfZe5LgT"
    },
    "instructions": [{ "type": "slack_default" }],
    "model": {
      "type": "slack_channel",
      "slack_channel_id": "slch_011CZkZmRt4vNq8sHbYw2KdX"
    }
  }
}
```

Three levels contribute here. The channel chose `claude-opus-5-6`, the Slack defaults (organization-wide values set in claude.ai) supplied "Be brief.", and the workspace turned Claude off. The developer should read `sources` one setting at a time.